**Does asking for `offline_access` change how I recover when a timeout swallows the exchange response but the link itself went through?**

Yes, the scopes decide it. The lost response held the connection ID and the OAuth tokens, which the exchange returns only once, so you have neither. If you requested `billing:attribution` alone, send the customer to approve again with that same scope, and the new exchange hands back the same connection ID plus a new access token. If you also requested `offline_access`, the scope that adds a refresh token, a repeat approval returns `invalid_grant` and leaves the connection as it was. You then follow the procedure for linking a customer again: unlink them and have them link anew. Both paths apply to Linked billing, in beta under Claude Platform OAuth.